How a key is obtained, and which header the LLM gateway reads, decide how Claude Code's credential is configured. If a command should fetch the key, the setting is `apiKeyHelper`. For a static key that the gateway expects as `Authorization: Bearer`, use the variable `ANTHROPIC_AUTH_TOKEN`. A static key destined for the `x-api-key` header belongs in `ANTHROPIC_API_KEY`. Organizations whose developers sign in with company accounts are exempt from this choice; all other rollouts pick one of these options so that requests to the gateway are authenticated.